A stock-photo library on the Build tier is rewriting one million captions with Claude. Its uploader submits the next chunk on a timer, without checking how much earlier work has finished, and the fourth chunk of 100,000 doesn't fit.

The Claude Message Batches API caps how many batch requests can be in the processing queue at the same time: 200,000 on the Start tier, 300,000 on Build, and 500,000 on Scale, shared across all models. A batch request is one part of a Message Batch, and every one counts individually. It stays in the queue until the model has successfully processed it.

Three unprocessed batches of 100,000 fill the Build queue. Have the uploader track outstanding batch requests and submit more only as processing frees room.